Three IDs go into a Python request that starts a Claude Managed Agents (beta) session for an agent whose Model Context Protocol (MCP) servers need credentials: the agent's, the environment's, and the vault's. The vault is the registered collection holding those credentials, and its ID is wrapped in a list. With an SDK `client` and existing `agent`, `environment` and `vault` objects, the method to call is `client.beta.sessions.create`:

```python
session = client.beta.sessions.create(
    agent=agent.id,
    environment_id=environment.id,
    vault_ids=[vault.id],
)
```